**Where a skill shows up, by how it reached the user**

The origin of a skill decides where a member of a Claude Team or Enterprise organization finds it. A skill provisioned by an owner or published to the organization is installed from the directory and belongs to **Organization skills**. One that a colleague shared directly looks grayed out until the user enables it, and it sits under **Shared with you**. Anything the user made or uploaded falls under **Personal skills**. All three sections are on the Customize > Skills page.